**HIPAA configuration for Claude Code (local mode) and Cowork (local mode)**

The HIPAA configuration for Claude Code (local mode) and Cowork (local mode) is a separate step that a Claude Enterprise organization's Primary Owner applies in addition to enabling HIPAA. Enabling HIPAA alone doesn't bring either product under the Business Associate Agreement (BAA). Claude Code (local mode) means Claude Code in the terminal and in the Code tab of Claude Desktop. Cowork (local mode) means Cowork in Claude Desktop. Currently, only organizations that have an Anthropic account team can get this configuration.